To obtain a given JSON Schema type in Claude structured outputs from PHP, choose the matching native PHP 8 property type and the Claude PHP SDK infers the schema type. For `"integer"` declare `int`, for `"number"` declare `float`, for `"boolean"` declare `bool`, for `"string"` declare `string`, and for `"array"` declare `array`. A nested object comes from a class that implements `StructuredOutputModel`.

```php
use Anthropic\Lib\Concerns\StructuredOutputModelTrait;
use Anthropic\Lib\Contracts\StructuredOutputModel;

class Address implements StructuredOutputModel { use StructuredOutputModelTrait; public string $street; }

class Profile implements StructuredOutputModel
{
    use StructuredOutputModelTrait;

    public int $age;         // "integer"
    public Address $address; // nested object
}
```